**Turning a Claude API response into one Python string**

Printing a model's answer, or searching it for tagged code, calls for a single string, while a Claude API response arrives as a series of content blocks. Filtering on `block.type == "text"` skips any block of another type, and `"".join` glues the remaining pieces together in order:

```python
"".join(block.text for block in response.content if block.type == "text")
```

In this expression, `response` is the object returned by `client.messages.create` in the Anthropic Python SDK. The Claude Cookbook uses it to read Claude Opus 5.5's final answer in the March 13, 2024 recipe "Using Haiku as a sub-agent."